Having inherited the marketing work of a colleague who left, Anil does not know which accounts are hooked up, how to run the next product push on several networks, or how last month's posts did. He prefers the terminal to dashboards.

Postiz, a social media automation plugin for Claude Code made by Nevo David, provides a full suite of CLI (command-line interface) commands for those three jobs: discovering connected accounts, creating multi-platform campaigns, and monitoring post performance.

Anil reaches them through prompts once the `POSTIZ_API_KEY` environment variable is set. For discovery, he can write "List all my connected social media integrations". A campaign starts from "Create a multi-platform campaign with a main post and follow-up comments". To monitor performance, the matching request is "Show me analytics for my recent posts". Postiz covers 28+ platforms, including LinkedIn, X and Facebook.